# What the user is told, stage by stage, in a TRES contact import

The tres-import-contacts skill belongs to the TRES Finance plugin for Claude Code and imports address-to-name mappings from a CSV or XLSX file into the TRES address book. Several of its instructions concern what Claude should report or ask. Arranged along the course of an import, they look like this.

**Reading the header row.** A first row with no recognizable column names leads to an explanation of the expected format and a request to fix the file. When column names exist but "Contact Address" isn't among them, the file can't be used, and the user gets a report of the columns found alongside the ones expected.

**Reading the data rows.** Two kinds of emptiness get their own message. One is a file that has headers and no data beneath them. The other is a file where Contact Name is blank in every row, which the skill attributes to the user probably uploading the unfilled template by mistake.

**Facing a very large file.** Above 500 rows, the skill has Claude warn that the import will take a while and ask for confirmation.

**After the last mutation.** When all the GraphQL write calls have completed, the skill presents a summary with three items. It gives the total number of contacts imported successfully, which means their name was set, and the total number of contacts whose tags were set. Any failures are then listed, each with the address involved and the error message.